**Is there a ceiling on what a PDF page image costs?**

*I work with large-format drawings saved as PDFs and want a worst-case number for the visual part before I choose a Claude model.*

The ceiling is 1,568 visual tokens per page image, and it is the same on every Claude model. The Claude API converts each PDF page to an image and fits that image within the limits of the Standard resolution tier, which is what produces the cap. Picking `claude-opus-5-6` or `claude-haiku-5-5` leaves the maximum unchanged.

For a 10-page set, the page images total 15,680 visual tokens at most. Add the extracted text separately: it typically runs 1,500–3,000 tokens per page depending on content density.